A developer who wants Claude to handle files and directories the way someone would in an ordinary editor does not have to design such a tool from scratch. The Claude API offers one whose schema Claude already knows: the text editor tool. Half of the work still falls to the developer, though. Claude knows how to ask for a file operation, but the application has to supply the implementation that performs it, because the schema is the only part that ships with Claude.